**A reply ends for a reason the code does not recognize**

Ingrid's C# application feeds long court transcripts to Claude for summaries. Some replies end early, and her `switch` on why the response stopped drops them into a default branch labeled "unknown". Her project uses version 12.37.0 of the Anthropic C# SDK.

A stop reason is the value in a response that says why generation ended. Version 12.38.0 (2026-07-23) of the SDK added a new one, `model_context_window_exceeded`, which names the case of exceeding the model's context window.

Ingrid upgrades to 12.38.0 or later and adds a dedicated case for `model_context_window_exceeded`. Her application can then tell these replies apart from ones that ended for other reasons and flag the affected transcripts for different handling.